The Unsplash plugin is an entry in the Claude marketplace, at claude.com/marketplace/plugins/unsplash. Its tagline reads "Find and use free HD images." According to the listing, it lets people find and use high-quality, free images from Unsplash, and the listing describes it as "Your visual companion for creating websites, blog posts, presentations, and more." The marketplace page carries an "Add to Claude" link and names 23 tools.